Inline agents draw their tools, MCP servers and skills from the session agent in Claude Managed Agents (beta). An inline agent is one that a workflow (an agent-written program that runs many agents) defines during a workflow run, and the session agent is the agent the session runs. What the inline agent has is a subset of what the session agent has. It gets all of them, but the API doesn't guarantee the full set. Each tool keeps its permission policy when an inline agent holds it.